# Pull request: return immediately from the subagent start tool (Claude Fable 5.1 coding agent)

**Background**

Our coding agent uses Claude Fable 5.1 as the lead agent, which delegates subtasks to subagents. Today a single tool launches a subagent and holds its response until that subagent is done, so the lead can do nothing else in the meantime.

**Changes**

1. The launch tool now returns as soon as the subagent has been started. It no longer carries the subagent's output.
2. When a subagent's result is ready, the harness passes it to the lead in a later `user` message.
3. A second tool is added, separate from the launch tool, which the lead can call to wait for a result. Starting and waiting are now two different actions.

**Expected effect**

On coding tasks, letting a Claude Fable 5.1 lead keep going while its subagents run lowers the average time to completion. Quality, token usage, and cost should stay similar, so this PR is about speed and makes no claim on the other three.

**Notes for reviewers**

* Please don't judge the change from one transcript. Claude Fable 5.1 frequently still waits for its subagents, and such a run may take about as long as it did before. The savings come from the runs in which the lead carries on with other work, which is why the figure to compare is the average.
* Check the delivery path closely. Because the launch tool has already returned by the time a subagent finishes, its response cannot contain the result. The later `user` message is what brings that result to the lead.
* Confirm that the launch tool does no hidden blocking. If it pauses until completion, the forced wait is back.